Launch location determines which project the agents work in when running Anthropic's orchestration mode example (Claude API, Python SDK, `claude-opus-5-6`). A developer who wants a repository reviewed changes into it and starts the program from there. Because no sandbox exists, the model's shell commands inherit every permission of that process. One exception applies to the location: with the `DOC_TEST_MODE` environment variable set for the automated harness, a temporary fixture directory is used and deleted at exit. In normal use the value comes from `os.getcwd()` and is stored in `WORK_DIR`.

```python
WORK_DIR = os.getcwd()
```